Hannah sells kitchen tools on Amazon and pays to promote them there. She wants to see which products and shopper searches bring in sales for the money spent, with her seller account's sales alongside.

In the Supermetrics Ads & Marketing Analytics plugin, listed in the Claude marketplace, the amazon-ads skill handles Amazon Ads reporting through Supermetrics. Its listing names three ad types: Sponsored Products, Sponsored Brands and Sponsored Display. For these it reports spend, sales, ACoS (advertising cost of sales) and ROAS (return on ad spend).

Results can be broken down by campaign, keyword, search term and ASIN, Amazon's product identifier. The ASIN breakdown answers Hannah's question about products, and the search term breakdown answers her question about shopper searches. The listing adds Seller Central sales as well, which covers the seller account figures she wants to view.